# Reference: gateway requirements for Claude for Microsoft 365

When the Claude add-in for Excel, PowerPoint, Word, and Outlook is managed from the Enterprise Admin Console, prompts go to your gateway or cloud provider. A gateway has to meet the requirements below.

## Every gateway

The gateway accepts members' tokens in `Authorization: Bearer` form. It also allows CORS from `https://pivot.claude.ai`, with the `authorization` header included.

## Gateways that use Microsoft sign-in

Microsoft sign-in connects the add-in with the work account signed in to Office. The gateway's issuer must be:

```text
https://login.microsoftonline.com/<tenant ID>/v2.0
```

The gateway takes either an access token or an ID token, and the access token is the better choice when possible.

**Access token.** The gateway needs a scope for its own API, written in one of two ways:

```text
api://example.com/.default
<client ID>/.default
```

The first names the API by a URI. The second uses the client ID of the Entra app on the Connection page.

**ID token.** Its lifetime is about an hour, and Office can keep handing back an expired one. The add-in allows up to 30 minutes for a replacement. During that time, opening the add-in or sending a message brings up the connection form, and connecting may fail until Office issues a new token. The message isn't sent, although its text usually reappears in the message box after connecting if the add-in stayed open.

## Gateways with an existing credential setup

If the add-in now gets gateway (or Foundry) credentials from Microsoft Entra ID or a bootstrap endpoint, signing in to the organization ends that setup for the member. Configure Microsoft sign-in beforehand. Where that isn't possible, or members use Excel, PowerPoint, or Word on the web, leave console sign-in off and keep the setup, since those members may otherwise need a token or key that doesn't renew.